Two lines in a crossword-clue assistant's C# codebase look as if they should match, yet only one has `new(...)` around its list of backup models. A newcomer tidies the inconsistency by removing the wrapper, and the project stops compiling.

The difference is required by the Anthropic C# SDK. On the beta messages request, `Fallbacks` does not accept a bare collection expression `[...]`, so the array form of server-side refusal fallbacks has to be wrapped:

```csharp
Fallbacks = new([new("claude-opus-4-8")]),
Betas = ["server-side-fallback-2026-07-01"],
```

On `BetaRefusalFallbackHandler`, the handler set in a client's `Handlers` (namespace `Anthropic.Helpers`), the list is written directly:

```csharp
new BetaRefusalFallbackHandler { Fallbacks = [new("claude-opus-4-8")] }
```

The wrapped request form is documented only for the Claude API and Claude Models on Google Cloud (Anthropic managed). The handler serves other platforms, though not `claude-sonnet-5-5` requests that send `between_tools`.